Each morning before doors open, an escape-room company's hint system sends Claude a one-word greeting to confirm that everything is reachable. The check should give up quickly on a stalled attempt yet try several more times, and the hints served later in the day must keep their normal settings.

In the Anthropic Python SDK, `with_options()` overrides client settings for one call without changing the client. A 5-second timeout with up to 5 retries looks like this:

```python
import anthropic

client = anthropic.Anthropic()

client.with_options(timeout=5.0, max_retries=5).messages.create(
    model="claude-opus-5-6",
    max_tokens=1024,
    messages=[{"role": "user", "content": "Hello"}],
)
```

Here `timeout=5.0` is in seconds, and `max_retries=5` replaces the default of 2. Other Claude API calls through `client` still have the 10-minute default timeout.